**Getting information out of a PDF attachment**

Suppose the detail a user needs sits inside a PDF attached to an email. In the example email agent that Anthropic sketched on September 29, 2025, Claude could handle this by writing code for three steps: fetching the file, turning it into text and searching the result. Anthropic uses the case to show how an agent made with the Claude Agent SDK does flexible computer work through a general-purpose tool, bash.